One alphabetical table of reps plus two or three sentences on the team is what a sales manager receives after asking how their team is doing in Common Room. Behind it are per-rep counts of `contactsResearched`, `recordsActioned`, `tasksMarkedDone` and `tasksDisqualified`, sequence sends, `tasksOpen` measured today and a week earlier, and numbers for the previous period. Before any of those, `actions` by `["rep","week"]` is pulled for the last 8 weeks with the current partial week included, to be read before anyone is flagged. The Common Room plugin's manager-report skill calls this the team snapshot.